**Q: My understanding is that anthropics/commerce-agents has a different long-session setting per model generation, but that a saved conversation can move between them. Correct?**

Yes on both counts. The 5.5 models, such as `claude-sonnet-5-5`, handle long sessions through `clear_tool_results_above_tokens`, while earlier models use `compact_history_above_tokens`. The repository's deployment guide says that a stored conversation continues on either side, so it can be picked up on a 5.5 model or on an earlier one. One case carries a warning. If an earlier model compacted a conversation that then returns to a 5.5 model, start a new session or drop the stored `thinking` blocks, because the API can refuse them otherwise.